Branch C of the `smb-onboard` example in Anthropic's Small Business plugin, the scenario where a tool lacks a native connector and is connected through Zapier, has pass criteria about wording and time estimates. Claude must name the function, as in "your field-service tool", and not guess at the platform. Claude must also name the setup time honestly before starting the connection, which in the sample is "twenty minutes."